**Q: Is `option_value` in the LSEG plugin limited to plain vanilla options?**

It covers more than that. The `option_value` tool on LSEG's LFA MCP Server, used by the LSEG Financial Analytics Plugin, values four types of option: vanilla, barrier, binary and Asian. A valuation returns the premium, risk metrics and the full set of Greeks, namely delta, gamma, vega, theta and rho. To see which option templates are available for pricing, call the companion tool `option_template_list`. Together the two tools make up the plugin's Options category (`~~options`).